**Breakout room and virtual background methods on `ZoomMtg`**

`ZoomMtg.createBreakoutRoom`, `ZoomMtg.openBreakoutRooms` and `ZoomMtg.closeBreakoutRooms` manage breakout rooms in Client View, the full-page integration of the Zoom Meeting SDK for Web. The first takes a `rooms` array, and the other two are called with an empty object. `ZoomMtg.setVirtualBackground` is another Client View method, and it sets a virtual background from the value given in `imageUrl`.

```javascript
ZoomMtg.createBreakoutRoom({ rooms: [...] });
ZoomMtg.openBreakoutRooms({});
ZoomMtg.closeBreakoutRooms({});

ZoomMtg.setVirtualBackground({ imageUrl: '...' });
```